Dot-product similarity, cosine similarity, and Euclidean distance all work with Voyage AI embeddings. Since Voyage AI normalizes its vectors to length 1, the dot product is equivalent to cosine similarity and can be computed more quickly. For the same reason, Euclidean distance ranks results exactly as cosine similarity does. This Python example scores documents with the dot product:

```python
import numpy as np
import voyageai

vo = voyageai.Client()
documents = ["Sample text 1", "Sample text 2"]
doc_embds = vo.embed(documents, model="voyage-4", input_type="document").embeddings
query_embd = vo.embed(["Sample query"], model="voyage-4", input_type="query").embeddings[0]
similarities = np.dot(doc_embds, query_embd)
```